Hana's report of her company's Claude API keys crashes with a `KeyError`. She built a dictionary of workspace IDs and names, yet some keys point to an ID that the dictionary doesn't contain.

That unknown ID is the default workspace. The Admin API's `client.beta.organization.workspaces.list()` doesn't return it, so an ID missing from the list belongs to it. In the Python SDK (`anthropic>=1.1.0`, admin credential required), a fallback label fixes the lookup:

```python
workspace_names = {w.id: w.name for w in client.beta.organization.workspaces.list(limit=1000)}
for key in client.beta.organization.api_keys.list(status="active", limit=1000):
    if key.scope.type == "workspace":
        where = workspace_names.get(key.scope.workspace_id, "Default")
    else:
        where = "(organization)"
    print(key.name, where)
```

The check on `key.scope.type` comes first, so Hana reads `workspace_id` only from keys scoped to a workspace. The rest are labeled `(organization)`.